Read everything accumulated so far, write only what the last turn added: that is how each request behaves in a steady multi-turn Claude API loop where prompt caching is working. In the response's `usage` object, the reads show up as a large `cache_read_input_tokens` that increases turn over turn, and the writes as a comparatively small `cache_creation_input_tokens`. Content past the final cache breakpoint is processed uncached and appears as `input_tokens`. This combination is called the healthy-loop signature.